One developer at a mobile games studio moves between ways of working with Claude during a day. She talks through a feature in conversation in the morning and writes code with it in the afternoon, and she does not want her issue tracker available in one place and missing in another.

If her studio uses enterprise-managed authorization, which Anthropic announced on June 18, 2026, her access stays consistent across Claude chat, Claude Code, and Cowork. Under the feature, an admin provisions MCP connectors, the Model Context Protocol links between Claude and work tools such as Linear, through the organization's identity provider. She inherits access through the groups and roles she already has there, and the same access holds in all three products.